A florist's delivery planner, built in Ruby, needs to print Claude's opening move on the dispatcher's screen and then let the rest run unattended. The developer has started copying replies and tool output into the message list manually.

That copying is unnecessary with the Ruby SDK's tool runner (beta). `next_message` advances one step, and by the time it returns, that turn's assistant message and tool result are already in `runner.params[:messages]`. `run_until_finished` completes the loop.

```ruby
message = runner.next_message
puts message.content

runner.run_until_finished
```

The `runner` comes from `client.beta.messages.tool_runner(...)`.

Taking over message history, where your code manages the messages in place of the runner, depends on where the change is made. Reassigning `runner.params[:messages]` takes over only when it happens inside an `each_message` or `each_streaming` block. Between `next_message` calls, as in the planner, it doesn't.